Some declined requests in a dental-lab assistant get answered by a second model and others don't, and the logs show no error either way. The app sends `"fallbacks": "default"` under the Claude API beta `server-side-fallback-2026-07-01`.

Default routing in server-side fallback picks a model from the refusal's category and leaves out candidates that don't suit the request:

- A model that the caller can't access is dropped with no error.
- When the request uses async tools, models that don't support them are skipped.
- When an image carries `"oversized_image": "error"`, a model that would resize it is dropped.

The original refusal stands if the category has no recommended model, or if removing inaccessible models leaves none for that category. When the requested model has no fallback models at all, the request runs on that model alone. The lab's interface therefore still needs a way to show a refusal.